**Is there a way to hook our Gainsight community up to Claude?**

Yes. The Claude marketplace on claude.com lists a plugin called Gainsight (Customer Communities). It is the Gainsight Community MCP, a connector that links your Gainsight Customer Community to Claude. Once the community is connected, you ask for what you want to know in natural language, for example which questions nobody has answered or how engagement is trending. The marketplace page carries the tagline "Ask your AI for the community insights you need" and has an "Add to Claude" link. The plugin's tools cover community administration, analytics and search.